A developer who lists a Model Context Protocol (MCP) server on registry.modelcontextprotocol.io does not thereby place the server's package, hosted in a third-party registry, in the public domain. What does enter the public domain is the submitted metadata, including the schema name, description, URLs and identifiers, along with other data submitted about servers and developers ("Registry Data"). The instrument used for this is CC0 1.0 Universal, named in the License provision of the terms for the official MCP Registry, currently a preview service.